Claude Code auto mode routes each tool call through a classifier targeted at blocking actions that are irreversible, destructive, or aimed outside the user's environment. Anthropic stated on August 7, 2026 that it believes auto mode reduces risk for most users. It also warned that auto mode relies on classification systems and therefore does not eliminate risk. For high-stakes changes to production infrastructure, Anthropic still recommends that users review Claude's actions themselves.